**Q: I wanted a tool-free session, so I passed an empty `tools` list in my Claude Managed Agents override and got a 400. The agent has a couple of skills, if that matters?**

It does matter. Skills require the `read` tool, so `agent_with_overrides` (the per-session configuration override) rejects clearing `tools` with a 400 error whenever the session's effective `skills` is non-empty. "Effective" means the value after overrides apply, and since you omitted `skills`, the session inherited the agent's.

Skills can be cleared freely, so empty both lists in the Python call:

```python
session = client.beta.sessions.create(
    agent={
        "type": "agent_with_overrides",
        "id": agent.id,
        "tools": [],
        "skills": [],
    },
    environment_id=environment_id,
)
```

If the session needs those skills, don't clear `tools`.